Uninterrupted access to Max features from one billing period to the next comes from automatic renewal, which is the default after subscribing to the Claude Max plan. No action is needed to continue, since renewal happens at the close of every period. Stopping does require a step: the subscriber cancels the paid plan, which can be done at any time.